Staff at an architecture firm like that Claude Desktop summarizes their inboxes, and now they want it to book meetings too. Their administrator, Helen, wants to switch on calendar changes only, with a way to back out.

The local Microsoft 365 connector is read-only while only read scopes (Microsoft Graph permissions) are granted. To let Claude take actions, Helen adds write scopes to the `scope` field of the connector's `managedMcpServers` entry and consents them on the app registration.

Each write tool appears only when its scope is in the entry's list. Listing `Calendars.ReadWrite` as the only write scope therefore exposes just the matching calendar tools. She also lists the standard read scopes to keep, since the connector requests exactly the listed set plus `User.Read` and `offline_access`. Removing the write scopes returns the connector to read-only, though revoking the consent itself is a separate step in Microsoft Entra.